Priority Tier is not supported on Claude Haiku 5.5. An organization that holds a Priority Tier commitment on Claude Haiku 4.5 cannot rely on it for the newer model, and it needs to plan capacity separately when migrating. This planning sits apart from the code changes of the migration, such as switching the model ID to `claude-haiku-5-5`.